A freelance developer, Tomás, is scoping a contract for a yoga studio that wants live classes inside its Android app. Before quoting a price he lists the pieces: how the meeting looks on screen, how the app authenticates, how instructors open a class and how members enter one. He wants to know whether one guide handles all of it.

The zoom-meeting-sdk-android skill, part of the partner-built Zoom plugin for Claude in anthropics/knowledge-work-plugins, matches his list. Its description names four areas: default and custom UI, PKCE plus SDK authentication, join and start flows, and Meeting SDK API integration. The wording in its front matter is:

```yaml
description: |
  Zoom Meeting SDK for Android native apps. Use when embedding Zoom meetings in Android with
  default/custom UI, PKCE + SDK auth, join/start flows, and Meeting SDK API integration.
```

The instructors' side corresponds to the start flow, and the members' side to the join flow.